Effort and thinking off interact on several Claude models in the Messages API. On those models, thinking can be turned off only with effort at `high` or below, and the effort level can't change partway through a conversation. Claude Opus 5, Claude Haiku 5.5 and Claude Sonnet 5.5 all carry the `high` cap. To see which models the effort limit covers, consult "Thinking types by model" in Claude Platform's Thinking configuration page.